The recommended container setup for computer use, in which Claude operates a desktop through the Messages API, follows three rules:

- Each session gets a dedicated container.
- The container holds no credentials and no directories mounted from the host.
- The container can reach only the network hosts the task uses.

Two things stay outside the container: the program that calls the Messages API, and the API key.